**When one backend does all the integration work**

Tomasz maintains the backend of a customer support app built on Claude. That one server holds the description of every action Claude can request, along with the code that carries each action out. Adding an integration means editing the same crowded codebase again.

The architecture of the Model Context Protocol (MCP) addresses this directly. MCP, a protocol that connects Claude to external services and data sources, shifts the burden of defining and executing tools from the developer's own server to specialized MCP servers. Both jobs move: the tool definitions and the tool execution.

In practice, Tomasz places the tools in an MCP server, which exposes them, and gives his application an MCP client, which consumes them. He can build both the server and the client with the MCP Python SDK.